**Prompts that a running background session doesn't receive**

A command such as the one below normally passes its prompt to a still-running Claude Code background session as the next turn:

```bash
claude --resume <session> "check the tests too"
```

No prompt is delivered while the session waits for you to answer a question, and a prompt whose first character is `/` or `!` is never delivered this way. Claude Code leaves the session unopened and explains why in a message containing `Your prompt was not sent to it`.